A hotel group's IT manager is filling in names for the five Claude Enterprise rollout decisions and hits a blank at Governance. The company has no AI Center of Excellence and nobody who plainly owns change management and enablement.

The blank doesn't block him, because Claude Academy's mapping of owners to decisions is a guide to who should be involved, not a rule. When a decision has no obvious owner, the administrator takes the characteristics that the role requires to whoever runs the function nearest to it and asks who should grow into the responsibility.

Here he carries the Governance description, ownership of change management and enablement, to the head of the closest function, perhaps staff training, and asks for a name. Leaving the slot empty is risky, since a decision without an owner is one of the quickest ways a rollout stalls.